**Q: I came across `managed-agents/sentry` in Anthropic's claude-quickstarts repo on GitHub. What does it actually do?**

It is a scheduled agent for triaging Sentry issues, built on Claude Managed Agents, which are agents that Anthropic runs for you with server-side sessions and sandboxed tools. On each run the agent connects to Sentry's hosted MCP server and ranks the issues from the last 24 hours. When Seer is available, the agent also asks it for root-cause analysis and remediation guidance. The result is a one-page file, `TRIAGE_REPORT.md`, which the session writes to `/mnt/session/outputs/`. The code lives in the anthropics/claude-quickstarts repository under `managed-agents/sentry`.